Three questions about Claude Code across an organization are who builds with it, how much of that use Clover already protects, and where gaps remain. Clover Security answers them for security teams by drawing on the Claude Compliance API, which is available to Claude Enterprise plans and Claude Platform customers. After showing that picture, the integration carries Clover's security controls to every developer.